Cash-flow-snapshot, in Anthropic's small-business plugin, picks the format of its forecast page from the `Output preference` stored in the owner's `## Business context` block, and it never defaults to a markdown file. The default is a visual artifact: an HTML page in the house style, also used when the preference is "best for skill". It shows the 30/60/90-day nets as stat tiles with the confidence range as context, a transaction table with right-aligned amounts, and a small header panel for sources and opening balance. Each risk carries a status pill: critical for a projected shortfall, warn for late-payer and thin-data flags.